Workload Identity Federation (WIF) and `ant auth login` split authentication on the Claude Platform between them. WIF serves workloads, giving them short-lived credentials at request time, while interactive sessions are covered by this command:

```
ant auth login
```

Anthropic said on June 17, 2026 that with the two together, developers never have to handle a static API key when building with the Claude Platform.